To see which Claude.ai chat conversations users have viewed, query the activity feed of the Claude Compliance API. An entry for a view names the conversation in `claude_chat_id` and, for a chat that belongs to a project, can name that project in `claude_project_id`, which may be missing or null. The entry's `actor` field records who acted. These view events have the type `claude_chat_viewed`, so the following request limits the results to them:

```
GET /v1/compliance/activities?activity_types[]=claude_chat_viewed
```